**Briefing: four principles behind the `design-handoff` skill**

Anthropic's GitHub repository anthropics/knowledge-work-plugins contains a design plugin, and within it the `design-handoff` skill, which tells Claude how to write developer handoff specs. Four numbered principles govern what those specs should be like.

**"Don't assume"** comes first. The skill's reasoning is direct: "If it's not specified, the developer will guess. Specify everything."

**"Use tokens, not values"** is second. A design token is a name that stands for a value in a design system, and the skill asks for the name. Its example is to reference `spacing-md` and not `16px`.

**"Show all states"** is third, and it lists seven states to specify: default, hover, active, disabled, loading, error and empty. Three of the seven also appear among the content specifications that the skill asks a handoff to include. That area covers character limits, truncation behavior, empty states, loading states and error states, so the final three items on the content list match the loading, error and empty states named in the principle.

**"Describe the why"** is last. The skill holds that giving the reason for a design decision helps developers make good judgment calls. Its sample sentence reads: "This collapses on mobile because users primarily use one-handed". The first half of that sentence states a behavior, and the second half supplies the reason a developer can draw on when making a decision.